**Two Google-side settings to check before EFS enrollment**

Data sharing and data retention, as Google Cloud configures them for Claude models, are the two settings a platform checks before it enrolls a project in Enterprise Frontier Safeguards (EFS, in beta, which Google Cloud calls Preview). Both must be off for Claude models in every project the platform linked, not only in the one that calls Claude. Leaving either on means Anthropic can retain that project's requests outside the platform's Cloud Storage bucket. New projects start with both off. Cyber Verification Program users ask their Anthropic account team before changing either one.